A harmless comment such as "I hate Mondays." needs only a false flag, whereas a threat calls for a true flag, the categories it breaks and a reason. Anthropic's binary moderation example for the Claude API in Python covers both outcomes. With no violation, the category list comes back as `[]` and the explanation as `None`. The function that returns `contains_violation, violated_categories, explanation` in this way is `moderate_message`:

```python
violation, violated_categories, explanation = moderate_message(
    comment, unsafe_categories
)

if violation:
    print(f"Violated Categories: {', '.join(violated_categories)}")
    print(f"Explanation: {explanation}")
else:
    print("No issues detected.")
```